**Side by side: `/claude-api build-eval` with and without `AskUserQuestion`**

The `claude-api` skill's `/claude-api build-eval` command builds an eval, a runnable measurement of a Claude app, by interviewing the user. How it collects decisions depends on whether `AskUserQuestion`, a tool for multiple-choice questions, is available. Headless runs are the case where it isn't.

| | Tool available | Tool unavailable (headless) |
|---|---|---|
| Question style | Multiple choice, two to four concrete options per question | One short question |
| Grouping | Up to four related questions in one call | One at a time |
| "Other" option | A free-text one is appended by the tool, so none is written by hand | Not applicable |

The interview opens on the same topic either way, which is what the user wants to measure. An argument passed with the command is treated as the answer to that first question. For example:

```
/claude-api build-eval ticket routing accuracy
```

Here "ticket routing accuracy" stands in for the opening answer, and the assistant confirms it instead of asking from scratch.

Two approvals are always needed: the user signs off on the inputs and on the grading method. In a session where the other decisions are clicks, these sign-offs are the only places where the assistant waits for prose. What counts as approval is strict. The user has to give a clear yes. No reply is not a yes, and the assistant deciding for itself that the proposal looks fine is not one either.